The `max_tokens` value (`maxTokens` in Java and PHP, `MaxTokens` in C# and Go) should be about double the output expected from Claude Opus 5.6, thinking included, whenever structured outputs or strict tool use are in play. The reason is that a response can consume more output tokens than it hands back. The same requests need retry logic for 429 and 529 errors, because the API can return either status when it compiles a JSON output schema.